Some weeks after a job was quoted, a plant controller wants to know who accepted the proposed way of making the part, and when. She opens the estimate file expecting a name and a time.

The geometry estimate contract in Anthropic's claude-for-manufacturing plugin provides both. A geometry estimate records a part's stock, features, setups and operations, and it ends with an `approval` block. `approval.by` is a string or null naming the estimator who ruled. `approval.at` is a timestamp with a time zone, or null, following rule 4 of the plugin's handoff contracts.

Both fields are required whenever `approval.status` is not `draft`. A `declined` estimate therefore needs the name and the zoned timestamp just as a `confirmed` one does. While the status is still `draft`, no estimator has ruled, and the contract's worked example leaves `by` and `at` null.